Priya has just taken over IT administration at a furniture wholesaler, and her manager asks a simple question: when staff tag `@Claude` in Slack, what is the thing that actually holds its settings and its running work? The config-guide skill of the claude-tag-troubleshoot plugin, published in Anthropic's GitHub repository anthropics/claude-tag-plugins, calls that thing an agent. An agent is the unit of identity for @Claude. It owns sessions, and it carries six kinds of configuration: the model, skills, plugins, default GitHub repos, the default environment and custom instructions. So when Priya wants to know which model answers, which repositories are the defaults or what standing instructions apply, she is asking about the configuration of an agent. Her explanation to her manager can be that one sentence: the agent is who @Claude is, and its settings live there.